Customer-managed encryption keys (CMEK) let Anthropic encrypt certain stored Claude data with a key that the customer holds, and the effects depend on the product in use. The product, for example Claude Platform or Claude Enterprise, determines three things: what the customer's key encrypts, what remains under Anthropic's key, and which features turn off or change.